`predefined_agents` in the workflows configuration of the Claude Managed Agents beta Agents API is an optional array of the predefined (saved) agents that a workflow run's plan can use. A plan is the program the agent writes for the run. The array accepts at most 20 entries and defaults to null. An empty list means the same thing as null, namely no predefined agents, so this configuration provides none:

```json
{
  "type": "enabled",
  "predefined_agents": []
}
```